Suppose a user moved a project into Claude, then kept working on it in the old desktop app while access lasted. The later work won't appear in Claude on its own, and the remedy is a second add. Sharing, upgrading, or archiving the project in Claude in the meantime rules the second add out. Otherwise, the user repeats the move of their standalone Claude Science app work through claude.ai/move-claude-science.